# How to Embed the Zoom-Hosted Cobrowse Agent Portal

In the Zoom Cobrowse SDK, the agent is the support person who views and interacts with a customer's browser. According to the Cobrowse get-started guide in the partner-built Zoom plugin for Claude (anthropics/knowledge-work-plugins), agents connect by embedding an iframe that loads an agent portal hosted by Zoom.

**1. Add the iframe with an empty `src`.** Its `allow` attribute must include five permissions: autoplay, camera, microphone, display-capture and geolocation.

```html
<iframe 
  id="agent-iframe"
  width="1024" 
  height="768"
  src=""
  allow="autoplay *; camera *; microphone *; display-capture *; geolocation *;"
></iframe>
```

**2. Request an agent token.** POST JSON to your own token service with `role: 2`, which identifies an agent, plus a `userId` and a `userName`. The response contains a JSON Web Token (JWT) in its `token` field.

**3. Point the iframe at the portal.** The agent JWT goes in the `access_token` parameter of the portal URL.

**4. Run it on page load.** The guide wraps steps 2 and 3 in `connectAgent()` and calls the function immediately.

```javascript
async function connectAgent() {
  try {
    const response = await fetch("https://YOUR_TOKEN_SERVICE_BASE_URL", {
      method: "POST",
      headers: { "Content-Type": "application/json" },
      body: JSON.stringify({
        role: 2,
        userId: "agent_" + Date.now(),
        userName: "Support Agent"
      })
    });
    const { token } = await response.json();

    const iframe = document.getElementById("agent-iframe");
    iframe.src = `https://us01-zcb.zoom.us/sdkapi/zcb/frame-templates/desk?access_token=${token}`;
  } catch (error) {
    console.error("Failed to connect agent:", error);
  }
}

connectAgent();
```

Replace `YOUR_TOKEN_SERVICE_BASE_URL` with the base URL configured for your token service.